**Verifier patterns #5 and #6 in the math-olympiad skill**

Patterns #5 and #6 belong to the set of checks that verifier agents apply to proofs in the math-olympiad skill from anthropics/claude-plugins-official. Under pattern #5, the verifier re-checks the hypotheses of each invoked theorem from scratch; the skill's example is that "continuous on [0,1]" is not the same as "continuous on ℝ". Under pattern #6, the verifier looks for any infinite sum "bounded" via a regularized value and checks the boundary, because a pole there means the sum diverges.